**Having a classifier screen Claude's actions in Claude Desktop on 3P**

An organization that wants risky actions stopped by an automated review while Claude works can rely on a safety classifier built for that job. The classifier looks at what Claude is doing and blocks whatever it considers risky. In Claude Desktop on 3P, the mode that puts this classifier in charge is called Auto mode. One prerequisite applies: the model in use has to be one that supports Auto mode.